The `event_poll_interval` key in the `store` section (`CMA_STORE__EVENT_POLL_INTERVAL` as a variable) is a duration that defaults to `25ms`. At that interval, each self-hosted Claude Managed Agents server queries the database for the latest events in the sessions that its clients are streaming. An event recorded by another server waits at most about this long before it reaches the stream. The setting applies only with `store.backend: postgres`.

```yaml
store:
  backend: postgres
  event_poll_interval: 25ms
```